**Q: I found a REVIEW.md in Anthropic's Ruby SDK repo. What is it for?**

REVIEW.md in the GitHub repository anthropics/anthropic-sdk-ruby, home of the Anthropic SDK for Ruby, contains instructions for code review. It gives a reviewer two kinds of list. One names the things to report as "Important", in addition to functional bugs. The other names the things a reviewer should not report.

The first entry on the list of things to report is a violation of the repository's `CLAUDE.md` file. When raising one, the reviewer has to quote the rule from `CLAUDE.md` that was broken.